Converting a working non-streaming cURL request for the Claude Messages API into a streaming one is done in the JSON body. Keep the address `https://api.anthropic.com/v1/messages` and keep the `Content-Type`, `x-api-key` and `anthropic-version` headers as they are. The reply format changes: the server answers with Server-Sent Events (SSE), a sequence of named events. The switch that causes this is the boolean `"stream": true`.

```json
{"model": "claude-opus-5-6", "max_tokens": 64000, "stream": true, "messages": [{"role": "user", "content": "Write a limerick"}]}
```